**Why an `xargs` command asks for permission despite an allow rule**

You may have a rule permitting `rm` or `sed` and still get a permission prompt from Claude Code, or a refusal under `claude -p`, when the command is launched through `xargs`. This follows from a breaking change released December 14, 2026, in Claude Code 2.1.347. After it, commands run by `xargs` fell outside Bash allow rules like `Bash(sed *)` and `Bash(rm *)`.